To script a workspace's exit from a customer-owned bucket in Python, send one Admin API workspace update and read the storage type back, guarding against missing values. Setting `safeguards_storage` is not enough if `transcripts_storage` also names the bucket; this version covers that case. `human_review` is enabled because Anthropic can refuse a detach that leaves Anthropic Human Review off. The call is `client.beta.organization.workspaces.update` with the Enterprise Frontier Safeguards beta `efs-2026-10-01`.

```python
client = anthropic.Anthropic()

workspace = client.beta.organization.workspaces.update(
    "wrkspc_01AbCdEfGhJkLmNpQrStUvWx",
    inference_data_privacy={
        "safeguards_storage": {"type": "internal"},
        "transcripts_storage": {"type": "internal"},
        "human_review": {"type": "enabled"},
    },
    betas=["efs-2026-10-01"],
)

privacy = workspace.inference_data_privacy
if privacy and privacy.safeguards_storage:
    print(privacy.safeguards_storage.type)
```